**What it takes to move a mod's value into reactive state**

Turning a variable in a Claude Code mod into a value that redraws its pane automatically touches three files. The type declaration file comes first, listing the value and its type under the plugin's name. The plugin manifest comes next, gaining the path of that declaration so `claude plugin validate` can check the code against it. The module comes last: it names the value with a default, reads it in the `ui.render` hook, and writes it from a callback. After these edits, the value lives in `$.state`.